Session history and lab notes can serve as the raw material for a progress report or a briefing for the principal investigator (PI), and a manuscript can be written and revised while its LaTeX or Markdown renders live. Anthropic describes both capabilities as part of Claude Science. They appear in the Claude Science product guide among the use cases for polishing and publishing results.